**I assumed Claude Platform on AWS supports region control on all the same models as the Claude API. Is that right?**

Not quite: the Claude Mythos models are missing. On Claude Platform on AWS, data residency, meaning the `inference_geo` control over where inference runs, is available for both the Messages API and Claude Managed Agents on these models:

- Claude Fable 5.2, 5.1 and 5
- Claude Opus 5.6, 5.5, 5, 4.8, 4.7 and 4.6
- Claude Sonnet 5.6, 5.5, 5 and 4.6
- Claude Haiku 5.5

No Mythos model, including Claude Mythos Preview, appears on the AWS data residency list. The first-party Claude API does list Claude Mythos 5.2, 5.1, 5 and Mythos Preview for this feature.